The last thinking title in a stream doesn't mark the end of Claude's reasoning. Titles, the short status lines that the Claude Messages API sends in beta under the `thinking-display-titles-2026-12-01` header, can cease while thinking continues. A gap in titles should therefore not be read as a stalled request. An app that wants to go on showing progress through the gap can add an estimated token count to the same stream.